A museum-tech contractor generates audio-guide scripts from exhibit catalogs and needs a short checklist to hand to a junior engineer. The contractor holds the key and bucket and answers No to the question about end users, so on Claude Platform one user profile can cover the whole application for Enterprise Frontier Safeguards (EFS).

The checklist runs in this order:

1. If the organization isn't set up yet, set it up first, using the Claude Console for the workspace step.
2. Get one user profile approved for the whole application.
3. Send that profile's ID on every request, in the `anthropic-user-profile-id` header, through the workspace with EFS on.

Steps 2 and 3 are the core of the path. Verification follows them: after the approval and before real traffic, the engineer sends test requests and checks that new objects appear in the bucket.